The `wrap-up` skill in the GitHub repository anthropics/launch-your-agent lists its triggers in its description. It is meant for the moment when the founder says "/wrap-up", "wrap up", "close it out" or "where do things stand with my agent". It is also meant to run at the end of a `/launch-your-agent` build, the companion skill that interviews a founder and launches an agent on Claude Managed Agents.

```
/wrap-up
```